**The file snapshots behind `/rewind` in Claude Code**

The `/rewind` command in Claude Code restores file snapshots, and those snapshots can be turned off or on from settings. All four settings locations accept the switch: the user file, the project file, the local file, and organization-deployed managed settings. The key to change when enabling or disabling the snapshots is `fileCheckpointingEnabled`.